Signed in to the Claude Console and with credit already on his account, Kwame, who runs the website for a community bike shop, can't tell which button produces the credential his repair-quote chatbot needs.

The credential is an Anthropic API key, and it is made on the API keys page of the Claude Console. Kwame opens that page, clicks Create key, and fills in the dialog that appears. The Console may first ask where his code runs. The dialog can include Name, Expires, Linked account, and Scope, although the fields he sees depend on his organization and role. Once the key is created, he copies it straight away, because the Console shows the full key only once.